**Getting `Invalid plugin installation URL` when I open my Claude Code plugin link in VS Code. What's wrong?**

Check the `marketplace` parameter. The Claude Code VS Code extension's `install-plugin` URL needs the marketplace's source there, and the marketplace's name isn't accepted. A source is a GitHub `owner/repo`, an `https://` URL, or a git SSH address such as `git@github.com:owner/repo.git`.

Compare your link with this one, where the `marketplace` value is a GitHub `owner/repo`:

```text
vscode://anthropic.claude-code/install-plugin?plugin=code-review&marketplace=anthropics/claude-plugins-official
```

If your link has a name in that position, replace it with the source and open the link again. For plugins in Anthropic's official marketplace you can omit `marketplace`, since `anthropics/claude-plugins-official` is the default.